**Troubleshooting: skill options missing in a Team or Enterprise organization**

Skills add specialized knowledge and workflows to Claude. On Team and Enterprise plans, several missing or inactive controls trace back to settings managed at the organization level.

**Symptom: the Skills section isn't visible, or skills are greyed out.**
Skills depend on the code execution environment and can't function without it. Code execution may be disabled for the organization or individually. For Team and Enterprise, the setting is in Organization settings > Plugins & skills, on the "Policy" tab, so ask your organization's owner to check it. People on Free, Pro, Max, and Ultra plans enable it themselves in Settings > Capabilities.

**Symptom: there is no option to create or upload a skill.**
An owner can turn off skill creation for users, so User-created skills may be switched off in your organization. On Enterprise plans with custom roles there is a second possibility: your role may not include the Create skills capability. In both cases you can still enable and use the skills your owner has provisioned. If you need to build your own, contact the owner.

**Symptom: a group is missing when you try to share a skill.**
Sharing with a group is available on Enterprise plans only. For a particular group to be offered, an organization owner must turn on its "Share resources with this group" visibility setting. Tell the owner which group you expected to see.

| What you notice | Setting to ask about |
|---|---|
| No Skills section, or greyed-out skills | Code execution |
| No create or upload option | User-created skills, or the Create skills capability |
| Group absent from sharing | Share resources with this group |